**Q: My mental model is that a tool living on someone else's MCP server has its own rules for when it fires, separate from the rest of my Claude API tools. Do I need to learn a second set of rules?**

There is no second set to learn. After a remote MCP server is connected through the Anthropic MCP connector API, its tools follow the same triggering behavior as any other tool. "Triggering" refers to when Claude uses a tool, and that decision is made the same way whether or not the tool comes from a remote MCP server.

The server-specific part is the setup: each server has its own documentation and its own connection instructions from the providing company. Connect only to servers you trust, after checking their security practices and terms.